`test-fixtures/corpus/threads/INC-2015.md` is a file in anthropics/oncall-kit, Anthropic's GitHub repository for the On-Call Kit. Its heading marks it as invented:

```
# INC-2015 — 2026-05-23 (FICTIONAL — test fixture)
```

The file is written as an incident thread. It opens with alerts-bot reporting that `mq-depth` is firing, and a responder named Priya Shah then lists investigation steps, gives a root cause, describes a fix and resolves the incident at +33m. The responder, the date and every technical detail are made up, so the file is test material and not a record of a real incident.